Priya administers a Claude Enterprise organization for a logistics company. The company owns a Plugin, and she wants to control by script how it is installed, once for the entire company and separately for the warehouse planners' group.

The Claude Plugins API has an endpoint for this job, Set Plugin Installation Setting:

```
POST /v1/organizations/plugins/{plugin_id}/installation_settings/{target}
```

It sets or changes the installation setting of an organization-owned Plugin, either for the whole organization or for one RBAC Group. Priya calls it once with `organization` as the target and once with the planners' group ID, which is prefixed `rbac_group_`. She authenticates with an Admin API key that has the `write:plugins` scope. The endpoint applies only to Plugins the organization owns, and a member-owned Plugin gets a 404. The Plugins API is available only to Claude Enterprise organizations without HIPAA readiness enabled.